**Q: Steps to switch the Claude Console to dark mode?**

There are three steps for changing the color mode of the Claude Console:

1. Log in to your Console account.
2. Go to platform.claude.com/settings/general.
3. Under Appearance, select Dark.

The same procedure covers the other color modes. At the third step, the Appearance setting lists System, Light, and Dark, so select Light or System instead if you want one of those. Returning to that page and making a different selection changes the color mode again.